Memory stores in Claude Managed Agents are collections of text documents that an agent both reads and writes. Their purpose is to make information persist across sessions. They also work with self-hosted sandboxes, which run the agent's tool calls on your own infrastructure: in that setup your worker downloads the memory store into the sandbox and syncs it back to the store.